**Q: If I drop `mcp-inspector --cli` into a GitHub-style CI job against a server that needs OAuth, won't it just sit there forever waiting for a login?**

It won't, as long as the job has no terminal attached. The MCP Inspector CLI's default is the same loopback OAuth flow that the Inspector TUI uses: it opens a browser and waits for a callback on localhost, and a CI job has no way to complete that. When you pass neither `--stored-auth-only` nor `--use-stored-auth`, and there is no TTY on stdin or stderr, the CLI fails fast with the error code `auth_required` (exit code `3`). It does not hang for fifteen minutes on a callback that nobody will finish. For predictable CI runs, pass `--stored-auth-only` explicitly.